**Covering every regional site of a bus operator**

A commuter chatbot answers from a bus operator whose regions each have their own address: `north.example.com`, `coast.example.com`, and new ones every year. Tired of adding them by hand, the developer tries `*.example.com` and the request is rejected with a 400.

Domain lists on the Claude Managed Agents `web_search` and `web_fetch` tools do not accept wildcards, and they have no need of one. A listed domain matches that host and all of its subdomains, so the plain entry `example.com` covers the main site, every region and `docs.example.com` as well. In Python:

```python
client = Anthropic()

agent = client.beta.agents.create(
    name="Bus Helper",
    model="claude-opus-5-6",
    tools=[
        {
            "type": "agent_toolset_20260401",
            "configs": [
                {"name": "web_fetch", "allowed_domains": ["example.com"]},
            ],
        }
    ],
)
```

Each tool carries its own list, so `web_search` needs the same entry if it should be limited too.